Imports flagged as unresolved in a monorepo even though they resolve, memory climbing while a project is being indexed, and a language for which Claude never reports diagnostics are all recognized language server problems in Claude Code. Missing diagnostics point to a server that didn't start, as does an `Executable not found in $PATH` row in the **Errors** tab that `/plugin` opens. All three issues are specific to code intelligence plugins, the plugins that link Claude Code to language servers.